**Reading PayPal Data at Month End**

Anthropic's Small Business plugin, kept in the GitHub repository anthropics/knowledge-work-plugins, contains a skill called month-end-prep. One of that skill's files, the Payment Processor Settlements Reference, describes settlement data from PayPal, Square and Stripe and sets out how their deposits are reconciled against QuickBooks bank deposits. This passage covers the PayPal material.

The PayPal connector returns either a Transaction History report or a Settlement report. The reference lists these as its key fields:

- `transaction_info.transaction_id`: the PayPal transaction ID.
- `transaction_info.transaction_initiation_date`: when the transaction occurred.
- `transaction_info.transaction_amount.value`: the gross amount, where a positive number means money coming in.
- `transaction_info.fee_amount.value`: PayPal's fee, shown as a negative number.
- `transaction_info.transaction_status`: the status code.
- `payer_info.email_address`: the customer's email, which is useful for matching.

Status decides which rows count. Only transactions coded `S` (Success) or `P` (Pending) are used. A transaction coded `F` (Funds on Hold) has not been deposited yet, so it is noted separately; it will show up in the following month's settlement.

Negative amounts need a second look. PayPal refunds appear as negative values with a `transaction_type` of `T1107` or `T1114`, and each should offset the sale that it reverses. The reference says not to report a refund as a discrepancy against the QuickBooks register, with one exception: when QuickBooks holds no corresponding credit.